Eight automation scenarios have ready-to-use solutions for Claude Code Action. Five concern pull request review: automatic code review, reviewing only specific file paths, reviewing contributions from external contributors, a custom review checklist and security-focused reviews. The other three are scheduled repository maintenance, issue auto-triage and labeling, and documentation sync on API changes. All eight appear in "Solutions & Use Cases", the `docs/solutions.md` guide of the anthropics/claude-code-action repository.